**Q: I'm trying to work out how long Anthropic keeps my data. I pay for Claude Pro and use Claude Code with it, and my employer has Claude for Work. Is it one set of rules for both?**

No, they fall under separate retention descriptions in the Anthropic Privacy Center. The commercial data retention policy applies to commercial products such as Claude for Work and the Anthropic API, so your employer's account is governed by that one. Your personal account is a consumer product. Claude Free, Pro and Max have their own separate Privacy Center article, and Claude Code follows that consumer article when it is used by an account on one of those plans. For your Pro subscription and its Claude Code sessions, read the consumer article.